**Version pins and other references that an update skips**

A version pin ties session creation to a specific agent version in Claude Managed Agents (beta). Updating the agent's model produces a new version, and the pin continues to select the old one until you change it. Scheduled deployments and agents that list this agent likewise keep the old version, and each has to be moved. Code that overrides the model when it creates a session is a further case: set the new model and its settings there too.